**Token-counting endpoint: one use and one limitation (Claude API)**

The token-counting endpoint of the Claude API can serve as an ingestion gate, a check applied to user-supplied input of unbounded size. The application counts first, then truncates, summarizes, or routes an oversize payload to the Files API. The endpoint rejects requests that contain server tools. For such a request, billed input is read from a real model call sent with this setting:

```
max_tokens: 1
```

That call is tiny, but it is paid.